**Comparing two proportions to set enrollment**

When a protocol's main outcome is the share of participants who achieve treatment success, the calculation needs one expected proportion for the control arm and another for the treatment arm, each between 0 and 1 (0.60 for 60%, for instance). Control goes in `--p1` and treatment in `--p2`. Anthropic's clinical-trial-protocol skill, found in the anthropics/healthcare repository, hands both to `scripts/sample_size_calculator.py` in binary mode:

```bash
python scripts/sample_size_calculator.py \
  --type binary \
  --p1 [control proportion] \
  --p2 [treatment proportion] \
  --alpha [user provided or 0.05] \
  --power [user provided or 0.80] \
  --dropout [user provided or 0.15] \
  --design [superiority or noninferiority] \
  --output waypoints/02_sample_size_calculation.json
```